**How long does Claude Code hang on to my old session transcripts, and can I shorten that?**

By default, Claude Code keeps session transcripts and other application data for 30 days and then deletes them. The setting that controls this is `cleanupPeriodDays`, which takes a whole number of days with a minimum of `1`. You can put it in any Claude Code settings file: user (`~/.claude/settings.json`), project (`.claude/settings.json`), local (`.claude/settings.local.json`), or the managed settings your organization deploys. To keep data for 20 days:

```json
{
  "cleanupPeriodDays": 20
}
```

Deletion runs as a background sweep that can be delayed or skipped, so some files may last longer. Transcripts of sessions you started or last continued in Claude Desktop or Cowork are kept past this period by default.